**Half price sounds too good. What's the catch with Claude's batch pricing? Should I move my support chatbot onto it as well?**

The discount is real: requests sent through the Message Batches API (`POST /v1/messages/batches`) cost 50% of standard Messages API prices. What you give up is the immediate reply. Batches are asynchronous, so you submit the whole set of requests first, wait for processing to end, and only then fetch the results. Most batches finish within 1 hour, and the maximum is 24 hours.

That rules out your chatbot, where a customer is waiting for each answer; keep it on the regular Messages API. Work that can wait, such as summarizing last month's closed tickets, fits a batch and runs at half the standard price.